# Review: An MCP Client That Plans to Skip `oneOf` and `anyOf`

**Change under review.** A Model Context Protocol (MCP) client would check embedded JSON schemas with a small hand-written parser, skip `oneOf` and `anyOf` as too complex, and build on the `enumNames` property in elicitation schemas (the `requestedSchema` field).

**Comment 1: the parser.** The worry about complexity is a known one. SEP-1613, the Final MCP proposal created on 2025-10-06 that made JSON Schema 2020-12 the default dialect, acknowledges that the SEP-1330 discussion raised concern about parsing advanced features like `oneOf` and `anyOf`. Its answer is that both belong to the JSON Schema standard and that mature validator libraries support them well. A well-tested validation library lets this client balance standards compliance with its parsing needs.

**Comment 2: upkeep.** SEP-1613 recommends a well-maintained JSON Schema validator library, kept updated like any other dependency. Please add the chosen library to the project's regular update routine.

**Comment 3: `enumNames`.** This property is non-standard. SEP-1330 (Elicitation Enum Schema Improvements), as SEP-1613 describes it, proposes deprecating `enumNames` in favor of patterns that comply with 2020-12, and the 2020-12 default directly enables that work. Check the current MCP specification before depending on the property, since SEP-1613 does not reflect protocol changes made after it was finalized.

**Comment 4: security.** SEP-1613 identified no specific security implications in the 2020-12 default. It counted the change as a minor security improvement, because removing ambiguity reduces validation mismatches between implementations and makes them more predictable. A client that skips standard keywords risks the kind of mismatch that the proposal set out to reduce.

**Verdict:** changes requested.